"Build Full-Stack Web Apps with AI" is the tagline of a Claude marketplace entry from Vercel. It describes an MCP server for Vercel's AI app builder, and the entry calls it the company's official server for that product. The app builder is v0, the marketplace entry is titled "v0", and the server itself goes by the name v0 MCP.